A contracts and start-up specialist at a US hospital is preparing a trial and asks what permission patients give for their health records to be used and passed to the company running the study.

For US studies, Section 10.3 of the clinical-trial-protocol skill in Anthropic's anthropics/life-sciences repository has participants sign a HIPAA Authorization. It permits use and disclosure of Protected Health Information (PHI) and covers four things: use of PHI for research, disclosure to the sponsor, disclosure to regulatory authorities, and disclosure for safety reporting.

The authorization also has to be specific. It states the types of PHI to be used, who may use or disclose it, and the purpose. It gives an expiration, or a statement that there is no expiration, and it sets out the participant's right to revoke. She checks her draft for all five details.